**First time in the Claude Console. Which buttons set up federation for an EKS cluster, and do I make the service account separately beforehand?**

The wizard creates it for you. Open the Workload identity page at `platform.claude.com/keys/workload-identity`, click **Connect workload**, and pick the **AWS** tile. From there you are guided through the three resources that Workload Identity Federation (WIF) needs before an EKS pod can reach the Claude API: a federation issuer for the cluster, an Anthropic service account, and a federation rule that maps matching tokens to that account.

Should you script the setup later, the issuer and rule values stay the same. What you type into the wizard is also what you would send to the Admin API.